**Walkthrough: how a specification gets loaded in Datadog's Temper**

Michael Segner's claude.com article "How Datadog built a 'universal machine tool' for Claude Code" (July 21, 2026) describes Temper, a deterministic kernel for which Datadog has an agent write specifications. The agent does not write the application code directly. A capability reaches a running system in these steps.

**Step 1: The capability is described by three contracts.**
- The *behavior* contract gives the states, the transitions, the preconditions and the safety properties that must hold.
- The *data contract* lists the entity types, their properties and the actions each type supports. It is published in machine-parseable form, so an agent can discover the full API without documentation.
- The *authorization* contract is default-deny, with scope-based approval.

**Step 2: The spec passes four independent layers.** The kernel will not load it otherwise.
1. Symbolic reasoning proves that each guard is satisfiable and each invariant is inductive.
2. Exhaustive state exploration visits every reachable state.
3. Deterministic simulation runs the actual production code path with seeded fault injection: drops, delays, reordering and crashes. Under the same seed, a failure reproduces exactly.
4. Randomized property testing runs about a thousand pseudorandom action sequences and shrinks any violation to a minimal counterexample.

On a small spec, the whole cascade runs in well under a second.

**Step 3: The kernel deploys the system that the spec describes.**

**When authorization denies something.** The denial is recorded as a pending decision. A human can approve that decision and hot-load it into the policy engine.